A developer used to the Claude API might reach for an API key when adding end-customer records on Google Cloud. For the Anthropic managed offering, that is the wrong credential: user profile creation authenticates with Google Cloud credentials. The calls are made against the organization-level base URL or through the newest platform SDK client, and each request's ID is then set with the SDK's user profile argument. This setup belongs to Claude Models on Google Cloud (Anthropic managed).